**Q: The company I cover is private, so there's no 10-K. I take it the modeling task in initiating-coverage only handles public filers?**

That belief is mistaken, because Task 2 (Financial Modeling) of Anthropic's initiating-coverage skill has a separate path for private companies. Claude is told to gather whatever data is available: financial statements if they can be obtained, press releases with revenue figures, funding announcements, and industry estimates or comparable company data. From that material it builds a simplified historical file containing estimated revenue if available, estimated margins (taken from comparables if needed), and key ratios and metrics. All assumptions and sources must be documented. The skill sits in the equity-research plugin of the anthropics/financial-services repository.